The server behind a museum's exhibit-planning agents refuses to come up. The only change was that the developer went back to release 0.17 and kept the newer configuration, including the part that gets each agent its own token for a collections tool.

That part is the likely cause. In self-hosted Claude Managed Agents, the `agent_identity.wag` setting belongs to workload authorization grants (WAG), a beta feature in which the server signs a short-lived token identifying an agent and trades it for an OAuth access token. A 0.17 or earlier release lacks grants entirely, and it can't start if `agent_identity.wag` is set.

The developer removes `agent_identity.wag` from the configuration before starting that release. The agents then have no grants while the old release runs. The `wag` credentials whose records were saved before the rollback, along with their vaults, stay in place.